An approver who receives an escalated contract issue should have everything needed to decide inside the message itself, without opening the agreement. That is the bar set for drafted escalation requests in Anthropic's commercial-legal plugin for in-house contracts teams. It appears in Step 4, "Draft the ask," of the plugin's escalation-flagger skill, published in the claude-for-legal GitHub repository.